**Q: Our profile has a full inference connection as a fallback. If Claude Desktop launches while the bootstrap server is down, scheduled tasks still follow the server's restrictions, right?**

They don't. On Claude Desktop 3.6556.1 or later, due scheduled tasks run with the device's complete connection, but without the connectors, restrictions, and other settings that only your bootstrap server sends. To keep a restriction on these runs, set it in the device's configuration too.

Claude Desktop 20.12914.0 or later first waits for three failed tries to reach the server, about two minutes. Earlier versions don't wait.

One case is different: on 20.24353.0 or later, if the device's connection differs from the one your server last named, tasks don't run until the server provides a valid connection.